The directory listing fields of a Claude Code plugin (`icon`, `documentationUrl`, `supportUrl`, `privacyPolicyUrl`, and `termsOfServiceUrl`, which Anthropic's directory reads for the plugin's listing) go in `plugin.json` and nowhere else. Placed in a marketplace entry, each one is reported as an unknown field by `claude plugin validate`. Inside `plugin.json`, the result depends on the Claude Code version. From v2.1.281 on, the command doesn't report them as unknown. Older versions print one `Unknown field` warning per field, which makes a `--strict` run fail.